Taking a user out of an organization is an HTTP DELETE to /v1/organizations/users/{user_id}, answered with a `UserRemoveResponse`. Despite the verb, the Anthropic Python SDK does not name the method `delete`: the users resource offers only `retrieve`, `update`, `list` and `remove`, with `create` absent as well. The call to make is `remove`, on `client.organization.users`, with the user's ID as its argument.

```python
# client is the SDK client
users = client.organization.users
users.remove(user_id)  # DELETE, returns UserRemoveResponse
```